Enterprise Admin Console settings can be ignored by Claude Code on a particular computer. When that computer already has any Claude Code managed setting, Claude Code there disregards the console unless those existing managed settings name the admin's organization. Anthropic stated this condition in its November 20, 2026 changelog entry on the console's beta support for Claude Code.